# Choosing between `validate_repository` and `validate_archive`

Before connecting a plugin marketplace to a Claude Enterprise organization, you can ask the Plugins API what a synchronization of its content would do. Two endpoints answer, and neither connects or stores anything. Both need an Enterprise Admin API key. Claude Console organizations and organizations with HIPAA readiness enabled have no access to this API.

**The marketplace is a public GitHub repository.** Call `POST /v1/organizations/plugin_marketplaces/validate_repository` with a JSON body. `repository_url` is required and holds the `https://` URL of a public repository on github.com. `ref` is optional and takes a branch name or a full 40-character commit SHA. Left out or `null`, it falls back to the branch a synchronization would read, which is usually the default branch.

**The repository is private or hosted elsewhere.** Call `POST /v1/organizations/plugin_marketplaces/validate_archive` and upload a `.zip` of the marketplace directory. `validate_repository` reads anonymously, so it would report a private repository as not found. The upload is `multipart/form-data` with a single part, `archive`, sent as a file with a file name; any additional form field is refused. The file can be up to 32 MB, must use only DEFLATE or STORE compression, and holds its contents at the root or inside one wrapping folder, the layout a Git host's download produces.

**Limits that the choice does not remove.** Plugin sources outside the repository are treated the same way by both endpoints:

- A source on GitHub is read anonymously. If it is private, it is reported as not found, even when you uploaded an archive. The report can also say that a GitHub sign-in is needed, with the code `marketplace_repo_sign_in_required`.
- A source on any other host is not fetched. That plugin normally receives a `marketplace_validate_source_not_checked` warning, and the check happens when the marketplace really synchronizes.